**The List Events URL on Google Cloud (Anthropic managed)**

List Events, the Claude Managed Agents beta operation that returns a session's events, is served from `claude.googleapis.com` on Google Cloud (Anthropic managed). The path names the project, the `global` location and the workspace ID, then continues with `/invoke` and the normal API path:

```
https://claude.googleapis.com/v1/projects/$ANTHROPIC_GOOGLE_CLOUD_PROJECT/locations/global/workspaces/$ANTHROPIC_GOOGLE_CLOUD_WORKSPACE_ID/invoke/v1/sessions/$SESSION_ID/events
```

Three values are filled in by the caller: the project, the workspace ID and the session ID.